Staff at a translation agency attach long manuscripts when they work with Claude. The agency's developer sees a successful trial verdict from his review server and marks "attachments covered" on his launch checklist.

The test doesn't support that conclusion. Inference hooks, available to Claude Enterprise organizations, send prompts and tool calls to an AI security server for an allow or deny verdict, and in beta they can check uploaded files too. File checks reach the server as file frames. **Test connection** sends only a synthetic test prompt and no file frame. A verdict from it shows that the server answered and nothing more. It leaves open whether the server inspects file frames and whether it accepts large request bodies. He needs to confirm both by other means before relying on the **Check files** setting for manuscripts.